**Getting past an approval check through GitHub settings**

Branch rules in GitHub decide what merges, so two kinds of access can get around an approval policy without changing it. A person able to bypass all the rules that require a check can merge regardless of its result. A repository admin can drop the requirement from that repository's own branch rules. Both apply to the **Claude Approvals** check, which has no blocking effect where it's optional.